Launch plans, quarterly calendars and 30/60/90-day plans are the kinds of multi-step marketing plan that one component of the ActiveCampaign plugin for Claude can produce, drawing on real data from an ActiveCampaign account. It stops at planning: being read-only, it does not execute what it proposes. This component is called `marketing-planner`.